Before a budget meeting, a chief operating officer asks her staff what a large company that rolled out an AI assistant counted as its main gain. One answer comes from World Wide Technology (WWT), which began using Claude in February 2026. For Greg Schloemann, VP in WWT's AI Transformation Office, the biggest win has been getting from idea to prototype to production much faster than WWT otherwise would. Anthropic's case study on WWT describes the route. Business teams used to wait for IT to build their tools, and requests arrived faster than IT could handle them. Now the people who own a process prototype the tool in Claude, which Schloemann said shows IT how the work really runs. WWT's engineers then harden the prototypes that prove themselves into applications for the whole company.